A command-line helper for a PHP essay-feedback service should print the ID of every Claude model, one per line. The first attempt looped straight over the result of `$client->models->list()`, and the loop variable turned out not to be a model at all.

List calls in the Claude API PHP SDK return a page, an object holding one portion of the results. Running `foreach` directly over a page yields pages, not items. Two methods reach the items, and the choice depends on how many are needed. `pagingEachItem()` fetches every item:

```php
foreach ($client->models->list()->pagingEachItem() as $model) {
    echo $model->id, "\n";
}
```

`getItems()` returns the items of the current page only. Since the helper must print the complete list, `pagingEachItem()` is the right one here; `getItems()` suits code that needs nothing beyond the page already fetched.